`jsonSchemaOutputFormat()` is a helper in Anthropic's TypeScript SDK, imported from `@anthropic-ai/sdk/helpers/json-schema`. It wraps a plain JSON schema so that `client.messages.parse()` can use it for structured outputs, the feature that makes Claude's response follow a schema. The parsed result appears in `response.parsed_output`.

```typescript
import { jsonSchemaOutputFormat } from "@anthropic-ai/sdk/helpers/json-schema";

const client = new Anthropic();

const response = await client.messages.parse({
  model: "claude-opus-5-6",
  max_tokens: 1024,
  messages: [{ role: "user", content: "Extract the name: John Smith wants a demo." }],
  output_config: {
    format: jsonSchemaOutputFormat({
      type: "object",
      properties: { name: { type: "string" } },
      required: ["name"],
      additionalProperties: false
    } as const)
  }
});
console.log(response.parsed_output);
```